**Q: If I switch Claude off for a whole Slack workspace in Terraform, that overrides whatever the individual channels say, right?**

No. In the Anthropic Terraform provider's `anthropic_beta_claude_tag_slack_workspace` resource, `settings.enabled` is a Boolean that says whether Claude is on, and a workspace value of `false` does not override a channel's `true`. When a channel has `enabled` set to `true`, Claude is on in that channel even though its workspace stores `false`.

```terraform
settings = {
  enabled = false
}
```

With this workspace configuration, a channel that stores `true` still has Claude turned on. Besides `true` and `false`, the attribute accepts null, which clears the stored value so that the setting is inherited.